Rather than request a special admin secret, a developer at a car-wash subscription service would like to reuse the kind of key already tied to his own account for a small script that reads organization details.

The Claude Platform Admin API can accept that, with two conditions. First, a personal key or service account key must be scoped to the organization to authenticate there. Second, the key gains no extra power by being pointed at the Admin API: it has the permissions of its linked account, so the script can do what that account can do.

He sends the key in the `x-api-key` header or the `authorization: Bearer` header. Some operations remain closed to it. Service-account, federation-issuer and federation-rule endpoints accept only an `org:admin` access token, and by default so do sensitive actions in a Claude Console organization, such as inviting a member.